A developer wiring the GitHub MCP server into Claude Managed Agents with the Go SDK writes no authentication into the agent definition. The declaration passed to `client.Beta.Agents.New` is just a name and an address:

```go
MCPServers: []anthropic.BetaManagedAgentsURLMCPServerParams{{
    Name: "github",
    URL:  "https://api.githubcopilot.com/mcp/",
}},
```

The credential for that URL is stored in a vault, the Managed Agents object that contains MCP server credentials. Agent and credential meet at session creation, where the session names the vaults to attach. The field that does this is `VaultIDs` on `anthropic.BetaSessionNewParams`, set as `VaultIDs: []string{vault.ID}`.